After switching a real-estate listing generator from Anthropic hosting to Azure hosting on Microsoft Foundry, the developer finds a lookup table of models that "might say no." It was written for the old setup, and she needs to know which rows no longer match.

That table tracks classifier refusals in the Messages API: successful responses with `stop_reason` set to `refusal`, returned when a safety classifier declines a request. Microsoft Foundry (hosted on Anthropic) lists twelve models for them. Seven of those are absent from the Microsoft Foundry (hosted on Azure) list: Claude Fable 5.2, Claude Fable 5.1, Claude Fable 5, Claude Mythos 5.2, Claude Mythos 5.1, Claude Mythos 5 and Claude Opus 5.6.

Her Azure table keeps five rows: Claude Opus 5.5, Claude Opus 5, Claude Sonnet 5.6, Claude Sonnet 5.5 and Claude Haiku 5.5. The `stop_reason` check stays in the code.